Listing `anthropics/claude-plugins-official` in the managed `strictKnownMarketplaces` allowlist makes Claude Code keep an already-registered official plugin marketplace available and, on a fresh machine, register it automatically at the first interactive terminal session. That registration most commonly misses three cases: non-interactive environments that run before the first interactive terminal session, machines where Claude Code has only run through the VS Code extension, and machines that already ran an interactive terminal session under a blocking policy such as the empty-array lockdown. In the last case Claude Code records the blocked attempt and doesn't retry after the policy changes.